`openid-client` v5 and NextAuth.js v4 share one setting name, `id_token_signed_response_alg`, but keep it in different places. Giving it the value `ES256` makes either library accept the ES256-signed ID tokens that Anthropic issues by default for Sign in with Claude (beta).

In `openid-client` v5, it belongs in the client's metadata:

```js
id_token_signed_response_alg: "ES256"
```

In NextAuth.js v4, it belongs in the provider's `client` option:

```js
client: { id_token_signed_response_alg: "ES256" }
```